`build-agent`, a skill in Anthropic's Small Business plugin, ends by telling Claude to offer to share the new skill with the team, with approval. Claude states what sharing means: who gets the skill, what data it can reach and what it can do unattended. It must be specific about the risk when the skill sends, spends or writes. Draft-only is recommended for shared skills that send anything, because a skill that emails customers while running for someone who did not build it and does not know its assumptions is a real hazard.